**Checking that Claude Code uses the organization's gateway**

An organization that sends Claude Code's model requests through a gateway, configured on the **Connection** page of the Enterprise Admin Console, can verify the setup from one signed-in developer's terminal. The developer starts `claude` and runs `/status`, and two things should be true. First, the words `isn't used` shouldn't appear about the connection in any row. Second, the gateway's address should be displayed, and the row that displays it is **Anthropic base URL**.